`max_tokens` (`maxTokens` in Java and PHP, `MaxTokens` in C# and Go) covers thinking on Claude Sonnet 5.6: tokens spent on thinking count toward it. This is one of three things that code written for thinking-off requests meets after moving to adaptive thinking. A response can also open with `thinking` blocks, and the progress updates that the model gives between tool calls are empty by default. None of these produces an API error, yet each can break the application, so its response-reading logic needs an update.